Whether you handle a credit token yourself depends on who writes the retry after a Claude refusal. Server-side fallback and client-side fallback apply the credit for you. A hand-written retry on the Messages API has to do two things: include the beta header `fallback-credit-2026-07-01`, and copy the refusal's `fallback_credit_token` onto the retry. That feature is fallback credit, a beta limited to select models. It is not available in Managed Agents.